# Five mistaken beliefs about the SDK message thread helper

Message threads are a beta feature of the Claude API that stores a conversation on the server for a short time. The SDK thread helper manages the `thread` parameter across turns.

**"A refusal clears everything that was waiting to be sent."** Messages staged with `thread.append(...)` (C# and Go: `thread.Append(...)`; PHP: `$thread->append(...)`), or supplied when the helper was created, remain staged and travel in the next turn's create request. Send a rephrased message. If a staged message provoked the refusal, build a new thread from the helper's params without it.

**"After a fallback, the thread moves to the fallback model."** With server-side fallback (available with threads on the Claude API), the API stores no fallback-written turn. The helper therefore uploads the whole conversation in a create request each turn until the requested model answers, and then it resumes continue requests. Switching models is a manual step: a new thread from the params, with the fallback `model` and no `fallbacks`.

**"Tool calls kept from a dropped stream are always safe to run."** They should be answered in the next message, with an exception. With a strict tool or a JSON output format, skip them and create a new thread that omits the response and ends with your last message.

**"Repeated `thread_not_found` errors make the helper stop threading."** That happens only with `unsupported_request_behavior` set to `continue_unthreaded`. The helper then drops `thread` when the first continue request after a replay (a full resend in a new create request) returns `thread_not_found` again, because the API might be unable to store that conversation. Otherwise it replays every turn.

**"The beta tool runner needs threads switched on."** It uses one by default, with `continue_unthreaded` when it creates the thread itself. To opt out, use `tool_runner(..., thread=False)` in Python or `BetaToolRunnerParams{DisableThread: true}` in Go.